The five ways to shorten a task built on the Claude API are fewer calls, a shorter time to first token (the delay before a response starts), fewer output tokens, faster output, and less time outside the model. Thinking tokens belong to the output token count whether or not they are displayed. The list follows from the approximate equation task time = calls × time to first token + output tokens ÷ output speed + everything else.